**Q: How can I tell from the API response whether a Claude Managed Agents deployment is set up to run on a timer?**

Look at `schedule`. In the Claude Managed Agents beta, a null `schedule` means the deployment is manual-only, and a present one enables scheduled execution. The object is a recurring cron schedule with `type: "cron"`, an `expression`, and an IANA `timezone` such as "America/Los_Angeles" or "UTC". The response adds computed timestamps for the last run and the next fire times:

```json
"schedule": {
  "expression": "0 9 * * 1-5",
  "timezone": "America/Los_Angeles",
  "type": "cron",
  "last_run_at": "2026-03-16T16:00:09Z",
  "upcoming_runs_at": ["2026-03-17T16:00:00Z", "2026-03-18T16:00:00Z"]
}
```

This schedule fires on weekdays at 9am Los Angeles time. Check `status` too, because a paused deployment has its autonomous triggers suppressed.